Private practice can mean handling several clients or matters, and the Product Legal plugin in the Claude marketplace has a skill intended for that situation. With it, a user can create a new matter workspace, list the workspaces, switch between them, close one, or detach to the practice level. Its name is `matter-workspace`.